Omar is porting a half-transparent light effect from an old graphics project into a backdrop for the Claude Code Desktop app's Code tab. His old code returned the full color with the opacity tacked on as a fourth number. In a Claude Code mod (a plugin that draws in the interface), the shader file computes each pixel's color on the GPU, and the color a pass returns is premultiplied. That means red, green and blue are each multiplied by alpha before they're returned. Omar ends his `picture` function, the TypeScript function that runs once per pixel, like this:

```typescript
const color = mix(vec3(0.25, 0.55, 1), vec3(1, 0.45, 0), warm)
const alpha = 0.7 * light
return vec4(color * alpha, alpha)
```

Here `warm` blends blue toward orange and `light` is the brightness he computed for the pixel. Shader backdrops use the `Shader` element, which requires Claude Code v2.1.326 or later in the Code tab.